If your Claude organization refuses an `ant` CLI admin sign-in with the message `This organization doesn't allow signing in without an API key`, you can still obtain a token for Admin API work. It comes with a limit: it manages the organization and cannot be used to call Claude. To get it, repeat the same setup commands, but drop the `--admin` flag from `ant auth login` and substitute `--scope "org:admin"`.